Whether a fixed thinking budget works depends on both model and platform. The Claude API accepts one on `claude-mythos-preview`, `claude-opus-4-5-20251101` and `claude-haiku-4-5-20251001`, and, with deprecated status, on `claude-opus-4-6` and `claude-sonnet-4-6`. Amazon Bedrock (bedrock-runtime), Claude Platform on AWS, Claude Models on Google Cloud (Anthropic managed or Google managed) and Microsoft Foundry hosted on Anthropic cover the same models except Claude Mythos Preview. Claude Haiku 4.5 is the sole option on Amazon Bedrock and on Microsoft Foundry hosted on Azure. The feature behind the budget is extended thinking, set with `budget_tokens`.